A person who wants a diagram, a chart, or an interactive visual can get one without leaving the chat by asking Claude on web or desktop, where this ability is in beta. The limit to keep in mind concerns photos and illustrations: an image-generation tool makes those, and Claude does not generate them in that manner. What Claude builds shows up directly in the conversation where it was discussed.